A logistics team runs a route-planning agent, one container per job, on its own servers. Their shell script is called whenever a job is claimed, and it needs to learn which delivery manifest to download. The manifest's S3 path was stored on the session at creation.

With self-hosted sandboxes in Claude Managed Agents (beta), the script gets that value by retrieving the session. A spawn script, or a handler passed to `ant beta:worker poll --on-work`, receives a claimed work item, which is a job taken from the environment's work queue. The item includes the session ID, which goes into this request:

```
GET /v1/sessions/{session_id}
```

The script reads `metadata` from the returned session (`Metadata` in the C# and Go SDKs). This extra call is required because the work item omits the metadata. The script then stages the manifest in the working directory before any tool runs.